Dmitri administers developer laptops for a game studio, a mix of Macs and native Windows machines. The team wants Claude to open pull requests and follow up on them, and he must decide which software versions to roll out first.

The commands involved are Claude Code's `/ship` and `/steward`, which each developer runs in a local clone. Their requirements are:

- **GitHub repositories**: Claude Code v2.1.333 or later.
- **GitLab, Bitbucket, or Azure DevOps repositories**: Claude Code v2.1.348 or later.
- **git**: 2.38 or later.
- **Native Windows**: a watch, the ongoing work in which Claude keeps checking the pull request and pushes fixes, also needs Git for Windows and Claude Code v2.1.339 or later.

A Windows developer on GitHub with v2.1.333 therefore still needs an update before a watch can run. Dmitri standardizes on v2.1.348, which meets every Claude Code version requirement listed.